A script that hits a Claude API rate limit needs a pause length before its next attempt. The failed response can supply one in seconds, and 60 seconds serves as the fallback when it is absent. With the Anthropic Python SDK, the code catches `anthropic.RateLimitError`, reaches the response through `e.response`, and looks up the `retry-after` header.

```python
import time

try:
    response = client.messages.create(...)
except anthropic.RateLimitError as e:
    wait = int(e.response.headers.get("retry-after", "60"))
    time.sleep(wait)
```